`clear_at_least` sets a minimum number of tokens that tool result clearing (`clear_tool_uses_20250919`) must remove each time it activates. If the Claude API can't clear at least that amount, it doesn't apply the strategy. The option has no default value. It helps determine whether clearing is worth breaking the prompt cache, since removing tool results invalidates cached prompt prefixes. Tool result clearing is a context editing strategy, in beta with the `context-management-2025-06-27` header. A Python edit requiring 5,000 tokens:

```python
{
    "type": "clear_tool_uses_20250919",
    "clear_at_least": {"type": "input_tokens", "value": 5000},
}
```